An engineering manager is reviewing a proposal for a Windows tutoring app. One developer wants to take every video frame from Zoom and draw it by hand "for flexibility," although the app only needs to show faces. The manager wants to know what that choice would cost.

The proposal describes the Raw Data Pipe in the Zoom Video SDK for Windows, where the application receives raw YUV420 frames and renders them itself. The `video-sdk/windows` skill in the partner-built Zoom plugin (anthropics/knowledge-work-plugins) lists four disadvantages. It is CPU intensive, and YUV conversion can cause frame drops. Manual rendering may show tearing or artifacts. It is complex, with more code to maintain. It is also slower than the Canvas API, in which the SDK renders directly to the application's window with no YUV conversion.

Since the tutoring app adds no filters, analysis or custom recording, the Canvas API avoids all four costs.